**Q: We distribute internal plugins to Claude Desktop with `organizationPluginsUrl`. The key is still in our profile, so they should keep loading, right?**

Not on v4.23118.0 or later. Claude Desktop v4.23118.0 (2026-11-05) removed `organizationPluginsUrl`, and the release marked this as a breaking change. Plugins that the key installed no longer load, and leaving the key set in your configuration doesn't keep them alive.

The replacement is the managed key `allowedPluginMarketplaces`. Move your plugin distribution to it. If users report that organization plugins disappeared after an update, check whether those plugins came from `organizationPluginsUrl`.